**Should every turn restart from the top of the model list?**

*Chatbot developer, fairly sure of the answer:* Our handler is stateless, so each new user message runs the fallback list from `claude-haiku-5-5` again, even after `claude-sonnet-5-5` rescued an earlier turn. That's fine, right?

*Answer:* Change that. After a second model answers a request that the first Claude model refused, the conversation should stay on the model that answered. In the Python SDK, `response.model` gives you that model's name once your retry loop finishes. Save it together with the conversation, then pass it as `model` on later calls to `client.messages.create`. In your case, once Claude Sonnet 5.5 has answered, the remaining turns of that conversation go to `claude-sonnet-5-5` instead of back to Claude Haiku 5.5.